**Troubleshooting entry: 404 on flagged messages that were sent with a user profile**

*Symptom.* Message reads, meaning Safety Cases API requests to read a flagged message, return 404 for messages that your application sent with a user profile.

*Step 1: see how far the failure reaches.* If every read fails on Claude Platform, look at the credential before the user profiles. Send an access token for flagged messages, and if either of these variables holds a different credential, clear it:

```bash
unset ANTHROPIC_API_KEY ANTHROPIC_AUTH_TOKEN
```

The same cleanup applies to a 403. After a 401, the variable to unset is `ANTHROPIC_AUTH_TOKEN`, if it contains an old token.

*Step 2: if only some reads fail, check the limits on message reads and retry later.* Continue when the 404 lasts.

*Step 3: consider the user profile causes for your platform.* On Claude Platform there are two: your credential can't read messages sent with a user profile, or the `anthropic-user-profile-id` header doesn't match the message. On Claude Platform on AWS and Claude Models on Google Cloud (Anthropic managed), sending the message with a user profile can be the cause by itself.

*Step 4: consider causes unrelated to user profiles.* On all three platforms, a lasting 404 can also mean that the message expired, that it isn't flagged anymore, or that it appears in none of your Safety Cases.

*If the error is something else.* For an error that Safety Cases API troubleshooting doesn't list, follow the Compliance API's error-handling guidance.